To remove the expected access-denied errors that Anthropic's customer-managed encryption key (CMEK) checks leave in CloudTrail on Claude Platform and Claude Enterprise, require three matches together. The account `915198916910` must appear in `userIdentity.accountId`. The key's ARN, in the form `arn:aws:kms:<REGION>:<AWS_ACCOUNT_ID>:key/<KEY_ID>`, must appear in `resources.ARN`. The value `Y21lay12YWxpZGF0aW9u` must appear in `requestParameters.encryptionContext.associatedData`.